**Setting the tone for every chat at once**

A high school chemistry teacher, Mr. Adeyemi, opens each conversation with the same paragraph: write for fifteen-year-olds, use short explanations, end with two practice questions. When he forgets to paste it, the replies come back in a different style.

Project instructions in a Claude project solve this. They are standing directions for how Claude should behave and respond, and Claude applies them to all chats within that project.

In his "Year 10 Chemistry" project, he does the following:

1. Clicks "Set project instructions."
2. Writes his paragraph about reading level, length and practice questions.
3. Clicks "Save instructions."

From then on, chats in that project follow these directions without his pasting anything. Projects are available to all Claude users, and a free account can create up to five.